**Design note: storing equipment manuals for a Claude-based help desk**

*Context.* Our help desk sends technicians' questions to Claude through the Messages API, and most answers depend on a few hundred PDF equipment manuals. The same manual is needed by many requests.

*Proposal.* Each manual goes to the Claude Files API a single time. The upload yields an identifier, and later Messages API requests cite it as `file_id` inside a content block. That removes the need to send a manual again for every call that uses it.

*Capacity.* Two ceilings apply. A single file may be at most 500 MB, and everything an organization stores may total at most 1 TB. The storage figure is counted per organization, so the manuals share it with whatever other teams have uploaded. Our largest manual is 80 MB and the full set is about 12 GB, so both limits leave room.

*Retention.* A stored file remains until someone deletes it or, if it was given the optional expiry, until that expiry arrives. Current manuals get no expiry. Retired editions would otherwise stay in storage, so the publishing job deletes them.

*Cost.* Uploading, listing and deleting files carry no charge. The bill comes from use: when a message draws on a manual, that content counts as input tokens. The cost forecast therefore follows the messages we send, and maintenance of the library adds nothing to it.

*Constraint.* The Files API is not offered on Amazon Bedrock or on Google Vertex AI. If the help desk later moves to either platform, this storage approach cannot move with it.